**Q: Where does the riv2025-long-horizon-coding-agent-demo police what its agent can run or touch? And is there anything tracking spend?**

Enforcement lives in `src/security.py`, which holds hooks that run before and after the agent's tool calls. Its security validation hooks include `bash_security_hook`, which every bash command passes through, and `universal_path_security_hook`, which every file operation passes through. The constants for the model, ports and security allowlists are in `src/config.py`.

For spend, `src/token_tracker.py` handles token usage tracking and cost limits, while `src/cloudwatch_metrics.py` publishes heartbeat metrics. The repository is archived and gets no security patches, and its README advises reviewing the IAM policies, the command allowlist and the test-verification gates against your own threat model before deploying to an account with real workloads or data.